**Q: Brand Voice plugin in Cowork: is `.claude/brand-voice-guidelines.md` resolved from the agent's current directory?**

It is not. The brand-voice-enforcement skill in Tribe AI's Brand Voice plugin instructs Claude to resolve `.claude/brand-voice-guidelines.md` relative to the user's working folder, and it explicitly warns against using a relative path from the agent's current working directory. The reason given is that in Claude Cowork the agent runs from a plugin cache directory, not from the user's project. When no working folder is set, the skill skips this file lookup and moves on to its next step, which is asking the user for guidelines.